**My TypeScript script seems to ignore the admin token I set. What am I missing?** *Same laptop I use for everyday Claude API work, now trying to set up customer-owned storage.*

Check whether `ANTHROPIC_API_KEY` is still set in that shell. When both `ANTHROPIC_API_KEY` and `ANTHROPIC_AUTH_TOKEN` are present, the Anthropic TypeScript SDK sends the API key rather than the token, and the other Anthropic SDKs do the same. Requests for customer-owned storage in Enterprise Frontier Safeguards (in beta) need an access token with the `org:admin` scope, from an account with the admin role. Remove the key before you run the script:

```bash
unset ANTHROPIC_API_KEY
```

Leave the token in `ANTHROPIC_AUTH_TOKEN`. If a request then returns a 401 error, get a new token, because it is short-lived.